# Design note: settings that override a user's status line in Claude Code

A user's status line is a shell command, set under `statusLine`, whose output Claude Code shows in a bar at the bottom of the interface. Two hook-related settings can stop it from running even when the script is correct. Both make an exception for managed settings, the settings an organization's administrator controls.

| Setting | Where it takes effect | Result | Way back |
|---|---|---|---|
| `disableAllHooks` | `true` outside managed settings, after settings precedence applies | Only a managed `statusLine` runs; without one, the status line is disabled | Remove the setting, or set it to `false` in the file that sets it |
| `allowManagedHooksOnly` | Set by the organization in managed settings | The custom status line disappears without warning; only a `statusLine` value in those managed settings can supply one | Ask the administrator whether it applies |

For `disableAllHooks`, the value that counts is the one left after precedence is resolved, and the fix belongs in the file that sets it. For `allowManagedHooksOnly`, an organization that wants its users to have a status line has to provide the `statusLine` value in managed settings.

Because a broken script and a blocking setting can both leave the bar empty, it helps to rule the script in or out. Launching with `claude --debug` logs the script's stderr on every status line invocation, and logs its exit code on the first invocation in a session. A second method is to ask Claude to read the settings file and execute the `statusLine` command directly, which surfaces any errors the command produces.